The `Authorization` header carries the credentials in the reference example for Get Workspace Member, the beta Claude API endpoint that retrieves one member of a Workspace. Its value is the word `Bearer` followed by the API key, which the example takes from the shell variable `ANTHROPIC_API_KEY`:

```bash
curl https://api.anthropic.com/v1/organizations/workspaces/$WORKSPACE_ID/members/$USER_ID \
    -H 'anthropic-version: 2026-10-21' \
    -H "Authorization: Bearer $ANTHROPIC_API_KEY"
```